**When Claude Code reads its settings files**

`.claude/settings.json`, `.claude/settings.local.json` and `~/.claude/settings.json` are Claude Code's project, personal project and global settings files. All three load the same way: Claude Code reads them at session start. Editing one during a session also has an effect, because most edits, though not all, apply to the running session.